**A Managed Agents session blocked on your answer**

Sometimes a Claude Managed Agents session, a beta feature, runs out of other work while a custom tool call lacks a result or a tool call lacks a confirmation. It moves forward only after all of the blocking calls have been resolved. To signal this state, the session sends `session.status_idle` with a `stop_reason.type` of `requires_action`. The client finds the outstanding calls by reading the IDs in `stop_reason.event_ids` on that same event.